Two partners in a café both talk about what staff cost them as a percentage, and they keep arriving at different figures. One divides by revenue and the other by total costs, and neither has ever written it down.

The report-builder skill in Anthropic's Small Business plugin has a rule for this: "Formulas are written out, not implied." It applies to the report spec, the saved definition that lists each metric in a report. According to the skill, "labor percent" means nothing on its own, while "payroll expense divided by net revenue" can be checked. In a spec the metric is written like this:

```
Labor percent  =  payroll expense / net revenue          [QuickBooks]
```

With the numerator and the denominator stated, either partner can redo the arithmetic and see whether the reported number holds.